Someone who browses with Microsoft Edge, Brave, Arc, Vivaldi, or Opera can give Claude Code browser automation without switching to Google Chrome, because other Chromium-based browsers qualify as well. The piece to install comes from the Chrome Web Store, and its minimum version is 1.0.36. That piece is the Claude in Chrome extension, a prerequisite for connecting Claude Code to the browser.